While designing an archive viewer for a manufacturing firm, a developer drafts a screen that shows only questions and answers. She is unsure what one record should cover when an employee works with Claude Code, and whether the actions that Claude took belong on the screen too.

The Compliance API on Claude Platform, whose session endpoints serve Claude Enterprise organizations, defines both units. A session is one single conversation with Claude. Its transcript is the ordered sequence of what occurred in that conversation: the user's prompts, the assistant's responses, and the tool calls together with their results.

She can therefore model one viewer record per session. Each record needs room for tool calls and tool results next to the prompts and responses, because a two-column question-and-answer layout would leave out part of the transcript.